Behind a home router with no public address, Dana runs an agent that should react to new orders from an online shop's MCP server. The subscription she wants can't be set up, and she had assumed every server must at least allow periodic checking.

No mode is mandatory in the MCP Events extension (SEP-3415, created 2026-10-05, for protocol revision `2026-07-28` and later). Each event type returned by `events/list` has a `delivery` field listing what it supports: any non-empty subset of `"poll"`, `"push"` and `"webhook"`. One type might show `"delivery": ["poll"]`, another `"delivery": ["webhook", "push", "poll"]`.

A client that cannot use any listed mode cannot subscribe to that event type. If the shop's order event lists only `"webhook"`, Dana's client has no public endpoint to receive callbacks, so it has no usable mode there.